**Tool choice in the unified Claude experience**

The unified Claude experience, in which chat and Claude Cowork share a single conversation, divides the work between user and Claude. The user describes the outcome they want in the conversation, and Claude uses the tools that the work needs. It is available on Pro, Max, and Ultra plans, and on Team and Enterprise plans where **Chat and Cowork unified** is turned on.